# Troubleshooting provider refusals in Claude Code

On managed machines with Claude Code v2.1.285 or later, the `allowedProviders` setting lists which services may be used to reach Claude. Without it, nothing is restricted. Read the refusal message first: it names what selected the provider and gives the steps to continue.

**A running session was refused after changing provider.**
Enforcement isn't limited to launch. Claude Code checks at startup, at login, and when the session next contacts the API, so moving to an unlisted provider mid-session fails too.

**Claude Code won't start on any provider.**
Inspect the list itself. An empty array refuses every provider, and so does an array in which no entry is a recognized provider name. In both cases Claude Code doesn't start on the machine.

**One provider is refused and an entry was reported.**
A name that Claude Code doesn't recognize is dropped and reported, while the remaining entries are still enforced. Correct the spelling of the dropped entry.

**The LLM gateway is refused even though `"customEndpoint"` is listed.**
That value covers the Anthropic API or a cloud provider's API directed at another host, through `ANTHROPIC_BASE_URL` or a provider endpoint variable such as `ANTHROPIC_BEDROCK_BASE_URL`. It requires a pin, which is the variable's value set in a managed `env` block. Compare the session's value with the pin, because only an exact match is admitted.

**Cowork in Claude Desktop is refused at start.**
When signed in to claude.ai, Cowork on the user's machine is treated as `"anthropic"`. Adding that value to the machine's list lets it start, at the cost of allowing direct Anthropic sessions under that list as well.